Fans post concert recaps to a setlist site written in TypeScript. The developer holds a plain JSON schema for a show and would prefer not to rewrite it in Zod or maintain his own parsing step.

Structured outputs make Claude's response follow a JSON schema, and the TypeScript SDK's `jsonSchemaOutputFormat()` wraps a plain schema so that `client.messages.parse()` accepts it as `output_config.format`. Zod doesn't have to be installed. The parsed value is in `response.parsed_output`.

```typescript
import { jsonSchemaOutputFormat } from "@anthropic-ai/sdk/helpers/json-schema";

const client = new Anthropic();

const response = await client.messages.parse({
  model: "claude-opus-5-6",
  max_tokens: 1024,
  messages: [{ role: "user", content: "The Low Tides played Dock Hall, no encore." }],
  output_config: {
    format: jsonSchemaOutputFormat({
      type: "object",
      properties: { band: { type: "string" }, encore: { type: "boolean" } },
      required: ["band", "encore"],
      additionalProperties: false
    } as const)
  }
});
console.log(response.parsed_output);
```

One caution: unlike `zodOutputFormat()`, this helper doesn't validate the response, so violations of constraints the API doesn't support, such as `minimum`, go uncaught.